**Decision guide: which heading takes this text?**

Protocol writers who use `FDA-Clinical-Protocol-Template.md`, the template in the clinical-trial-protocol skill of Anthropic's anthropics/healthcare repository, can place draft material by asking what it concerns.

**Is it about how the trial is built?** Use Section 4, Study Design. It has headings for the overall design, the scientific rationale for that design, the justification for dose, and the end of study definition.

**Is it about who takes part?** Use Section 5, Study Population, for inclusion criteria, exclusion criteria, lifestyle considerations, screen failures, and strategies for recruitment and retention.

**Is it about the drug, biologic or device itself?** Use Section 6, Study Intervention. The description and dosing belong under administration. Acquisition and accountability, formulation, appearance, packaging and labeling, product storage and stability, and preparation belong under 6.2. Randomization and blinding, as measures to minimize bias, also sit in Section 6, along with study intervention compliance and concomitant therapy, which includes rescue medicine. Dose therefore appears in two places: its justification in 4.3 and its administration in 6.1.2.

**Is it about an adverse event?** Use 8.3, whose nine subsections define adverse events (AE) and serious adverse events (SAE), classify an adverse event, set the time period and frequency for event assessment and follow-up, and cover AE reporting, SAE reporting, reporting events to participants, events of special interest and reporting of pregnancy.

**Is it about statistics?** Use Section 9, Statistical Considerations. Hypotheses go in 9.1, sample size determination in 9.2 and populations for analyses in 9.3. Statistical analyses go in 9.4, which starts with the general approach and then the analysis of the primary efficacy endpoint(s).